**One 403, two troubleshooting paths (Safety Cases API)**

The 403 error on a Safety Cases API message read, meaning a request to read a flagged message, is handled differently from one platform to another.

| Platform | What to do |
|---|---|
| Claude Platform on AWS | Compare your setup with each "Get access" step |
| Claude Models on Google Cloud (Anthropic managed) | Compare your setup with each "Get access" step |
| Claude Platform | Check the access token for flagged messages, and the IP allowlist if the organization has one |